The file format you want from Claude decides which Anthropic Skill to name. For a PowerPoint deck, the Claude Cookbook's financial applications notebook (October 15, 2025) sets `skill_id` to `pptx`. An Excel workbook takes `xlsx`, and a PDF document takes `pdf`. Only the ID changes between them, since `"type": "anthropic"` and `"version": "latest"` stay the same. A slide deck request in the notebook's Python code uses:

```python
[{"type": "anthropic", "skill_id": "pptx", "version": "latest"}]
```